Marcus leads four engineers who are studying the Model Context Protocol (MCP). He had begun drafting his own review questions in a spreadsheet so each person could check what they had learned, and he wondered how much calendar time to block.

The course they are taking, Claude Academy's "Model Context Protocol: Advanced Topics", already ends with such a check. It contains exactly one quiz, called "Assessment on MCP concepts" and labeled "Quiz 1 of 1". The listed time is 8 minutes. The quiz follows the final lesson, "State and the StreamableHTTP transport", and opens the "Assessment and next steps" part. The item after it is a completion badge.

Marcus sets the spreadsheet aside and asks each engineer to finish the lessons, reserve about 8 minutes for "Assessment on MCP concepts", and then continue to the completion badge.